A developer who needs an uploaded file for only two hours has to decide that when uploading it, because the Claude Files API doesn't allow an expiry to be changed afterward. With Go SDK 1.65.0 or later and no beta header, the duration goes into the upload parameters as a count of seconds passed through `anthropic.Int`. The field that receives it is `ExpiresInSeconds` in `anthropic.FileUploadParams`:

```go
meta, err := client.Files.Upload(ctx, anthropic.FileUploadParams{
    File:             anthropic.File(f, "upload_me.txt", "text/plain"),
    ExpiresInSeconds: anthropic.Int(7200),
})
```

The variable `f` is the open file. A file's expiry does not guarantee that it is deleted.